Load tests at a hotel-concierge chatbot company run in one noisy Claude Console workspace. The operations lead wants traces from everything else, including workspaces that new product teams will create next year, without maintaining a list.

This is decided by the **Workspaces** option on the OpenTelemetry destination, the setting that tells the Claude API where to send spans. A destination receives the spans of the workspaces that it covers, and it has three options:

- **All** covers every workspace in the organization, including the Default Workspace and workspaces created later.
- **Selected** covers only the workspaces that you choose.
- **All except** behaves like **All**, minus the workspaces that you choose.

**All except** fits here. The lead picks the load-test workspace in the search box under the options, and future workspaces are covered as they are created. **Selected** would cover only the ones picked.